**A user corrected a product ID three turns into the chat. Can I go back and patch their original message so the transcript reads cleanly?**

Leave the original as it is. In a Claude API agent that uses thinking, the `messages` history should only grow. The reason is preserved thinking, which ties every thinking block to whatever came before it in the conversation, so an earlier message is part of what the later blocks depend on. Put the correction at the end as a new user message. In the Python SDK:

```python
messages.append({"role": "user", "content": "I meant MUG-9, not MUG-7."})
```

The thinking blocks themselves are off limits too. If a tool loop edits or rebuilds them before sending them back, the Claude API returns a 400 error.